A computer science student named Priya has loaded thousands of product descriptions into Pinecone for a class project and has turned a test question into a vector with Voyage AI. She is stuck on what to hand to the search call and how to limit the number of results.

The Claude Cookbook recipe "Retrieval-augmented generation using Pinecone" (February 18, 2024) does this in Python with `index.query`, called on the object from `pc.Index(index_name)`:

```python
question_embed = vo.embed([USER_QUESTION], model="voyage-2", input_type="query")
results = index.query(vector=question_embed.embeddings, top_k=5, include_metadata=True)
```

The `vector` argument receives the `.embeddings` attribute of the Voyage result, not the result object itself. Setting `top_k=5` brought back five matches in the recipe's example, which asked about science gifts for a daughter. The third argument, `include_metadata=True`, accompanies matches that carry the stored description text.